Adoption, value by team, and cost per unit of work are the three unknowns that telemetry is meant to resolve for an organization running Claude Code. Put as questions, they ask whether developers actually use the tool, which teams get the most value from it, and what a feature or bug fix really costs. This framing comes from the executive summary of "A quickstart to measuring the return on your Claude Code investment", by Kashyap Coimbatore Murali.